"Should we build something proper for this, or just write a quick script?" Dana, who leads the platform team at a furniture retailer, hears that question whenever a developer wants Claude Code to reach the company's in-house inventory service or deployment dashboard.

Both halves of her problem appear in Anthropic's on-demand webinar "Claude Code Advanced Patterns: Subagents, MCP, and Scaling to Real Codebases." One topic is MCP integrations, which connect Claude Code to a team's internal tools and services. The session covers wiring Claude Code to those services with MCP. It pairs that with a question of judgment: knowing when a custom tool is worth building versus when a script will do. Dana can use the session to learn how the connection is made and how to decide which requests justify a custom tool. It is intended for developers who have already completed their first tasks with Claude Code.